A DeFi accountant wants a link that narrows the transaction list to contract calls carrying one particular four-byte code, and she may later need to single out one protocol or a few specific transactions.

The tres-ledger-link skill in the TRES Finance plugin for Claude Code lists comma-joined multi-select filters for this in TRES Finance ledger URLs. `methodIds` takes 4-byte hex method IDs such as `0xa9059cbb`, and `functions` takes decoded function names. `assets`, `automations`, `applications` and `protocols` each take the matching IDs. `transactionHash` takes one or more transaction hashes.

```
https://<org-subdomain>.tres.finance/ledger?methodIds=0xa9059cbb
```

One caution applies to hashes: when `transactionHash` is set, the dashboard ignores any date filter, and the skill tells Claude to warn the user if the request also mentions a date.